Lucia, a data analyst, has two MCP servers to write. One reads spreadsheets on her own machine and is started by the application she works in. The other fronts a company-wide metrics service that many clients will call. She has to decide how each one communicates. The Node/TypeScript SDK v2 guide of the mcp-builder skill, in the anthropics/skills repository, gives a short rule for choosing a transport: stdio for local tools that a host launches as a subprocess, and Streamable HTTP for remote services and multiple clients. Her spreadsheet tool takes stdio, which reads requests on stdin and writes responses on stdout. The metrics server takes Streamable HTTP:

```typescript
// Local tool
serveStdio(createServer);

// Remote service
const handler = createMcpHandler(createServer);
```

Both calls accept a server factory, a function that returns an `McpServer`.